# Troubleshooting `claude_args` in the Claude Code GitHub Action

These entries cover the `claude_args` input of `anthropics/claude-code-action`, the string of CLI arguments that the action hands to Claude Code.

## The run used a model you didn't expect

Check whether `claude_args` contains `--model`. If it doesn't, the model is a default determined by your account type and by the Claude Code version the action installs. That version can be behind the most recent release. Name the model explicitly:

```yaml
claude_args: "--model claude-sonnet-5"
```

## The run isn't using your MCP configuration

MCP, the Model Context Protocol, is an open standard that Claude Code can be configured to use. The `--mcp-config` argument supplies that configuration, and its value is a path. Confirm that the flag is present and that the path is right:

```yaml
claude_args: "--mcp-config /path/to/config.json"
```

## You need more detail about what happened

Add `--debug` to turn on debug output. It can sit beside the other flags in the same string:

```yaml
claude_args: "--debug --model claude-sonnet-5 --mcp-config /path/to/config.json"
```

## The workflow still uses the beta action

Look at the step's `uses` line. If it ends in `@beta`, update the workflow to v1, beginning by replacing `@beta` with `@v1`. The upgrade also moves CLI options such as `model` and `max_turns` out of their own inputs and into `claude_args`.